# Decision guide: which tool class to use in the Claude API Java SDK

Four tool features share one trait in the Java SDK for the Claude API: they are non-beta. Requests that use them go through `client.messages()`, and their classes come from `com.anthropic.models.messages`.

**Do you want Claude to search the web?** The class depends on the model and on where it is hosted.

| Situation | Class |
|---|---|
| Claude 4.6 and later models, including Fable and Mythos | `WebSearchTool20260318`, the variant with dynamic filtering |
| Older models | `WebSearchTool20250305` |
| Vertex | `WebSearchTool20250305` |
| Foundry deployments hosted on Azure | `WebSearchTool20250305` |

A recent model running on Vertex therefore still takes `WebSearchTool20250305`.

**Do you want the memory tool?** Its builder is completed without any setters:

```java
.addTool(MemoryTool20250818.builder().build())
```

**Do you want tool search?** Use the regex tool search class, and set its type on the builder before calling `.build()`:

```java
.addTool(ToolSearchToolRegex20251119.builder()
    .type(ToolSearchToolRegex20251119.Type.TOOL_SEARCH_TOOL_REGEX_20251119)
    .build())
```

The contrast with the memory tool is easy to overlook. `MemoryTool20250818` is built bare, whereas `ToolSearchToolRegex20251119` is given the constant `TOOL_SEARCH_TOOL_REGEX_20251119` from its nested `Type`.

**Do you want strict tool use for a tool you define?** The types involved are the plain `Tool` and its nested `Tool.InputSchema`, which describes the tool's input. Neither has a date suffix or a `Beta` prefix, and there is no need to switch to `client.beta().messages()` for this feature.